To keep a configured value from appearing in Terraform plan output, such as the output copied into pull-request comments and CI logs, mark that value as sensitive. The effect stops at the plan. With the beta Anthropic Terraform provider, a value marked this way is saved in Terraform state all the same, and state holds configured values as plain text.